The upgrade checklist for a museum's audio-guide chatbot has three lines: change the model name, run the tests, deploy. The prompt is never on the list, even though the bot has now lived through several Claude models.

A fourth line belongs there: audit the prompts against the model that is running. Each Claude model generation responds to prompts differently, so a prompt gradually collects text written for a model that is no longer in use. Auditing is a free win, meaning that it cuts spend without giving up quality.

The audit is due now, against the current model, and again at every model change. In Claude Code it takes one command from the bundled Claude API skill:

```text
/claude-api prompt-audit
```

The command reads the project's prompts and request code and reports what was written for a different model.